**Compliance API: how do I enumerate Cowork sessions running in Anthropic's cloud? Does it only cover one organization?**

Send a GET request to the remote sessions list endpoint of Anthropic's Compliance API:

```
GET /v1/compliance/apps/sessions/remote
```

It returns remote sessions, which is the API's name for Cowork sessions that run in Anthropic-managed cloud environments. The listing is not tied to a single organization. It spans the organizations that your key may read, so the key's read access determines which organizations' sessions appear in the results.